**Q: Some of our Claude Code hooks post to HTTP endpoints. Can I limit where they send requests, and which env vars end up in their headers?**

Two allowlist settings cover this for HTTP hooks, which are hooks whose handler receives the event as a POST request body:

- `allowedHttpHookUrls`: when it's defined, Claude Code runs an HTTP hook handler only if the handler's URL matches the merged allowlist.
- `httpHookAllowedEnvVars`: when it's defined, Claude Code interpolates only the environment variables on that list into hook headers.

Each restriction applies only once its setting is defined. Placement matters too. To cover hooks that your organization deploys, set the allowlists in managed settings. To cover other hooks, you can set them in any settings file.